**Q: I look after a self-hosted Temporal Server and a Temporal Cloud environment, and I rarely touch application code. Which part of the Temporal plugin for Claude is aimed at that kind of work?**

That is the `temporal-ops` skill. It administers and diagnoses running Temporal environments, whether they are on Temporal Cloud or a self-hosted Temporal Server. The skill works through the command-line tools `temporal` and `tcld`, and its description says explicitly that it is "not SDK code." Among the operations it lists are namespace CRUD (create, read, update and delete), Cloud capacity/APS and API-key rotation. Building workflows, activities or workers with a Temporal SDK is covered by a different skill in the same plugin, `temporal-developer`.